Who actually moves the pointer when Claude wants it moved? Claude expresses only the intent, in an abstract request like "move mouse," and the same holds when it asks to "take screenshot." Integration code on the developer's side has to convert that intent into a real operation in the virtual desktop. In the sandboxed environment for the computer use tool (`computer_toolset_20260801` on the Claude API), this code goes by the name tool implementations, one of the environment's five components.